A `document` block is one kind of content in a `user_message` initial event of the `anthropic_beta_deployment` resource, part of the Anthropic Terraform provider. It has three optional attributes. `source` is the source of the document data, `title` is the document's title, and `context` is additional context about the document for the model.

```terraform
document = {
  title   = "Order list"
  context = "Orders exported yesterday."
  source  = { file = { file_id = "..." } }
}
```